**From construction to dependent claims: the order of work in `/claim-chart` patent mode**

After the asserted claims are parsed into numbered elements, the `/claim-chart` skill in Anthropic's litigation-legal plugin (GitHub repository anthropics/claude-for-legal) moves Claude through the following stages.

**Step 2: settle the constructions to chart under.** For each term flagged as disputed, Claude is to say which constructions make the mapping work and which make it fail. An existing Markman order (the court's claim construction ruling) is applied. If the parties are still briefing construction, the chart is prepared under each side's proposal.

**Step 3: map.** Every element is taken against every target in five actions. Claude is to find evidence, quote it verbatim, characterize the mapping, set a state for the cell, and flag open questions. The pattern for an open question is "This maps if [X]. Need [teardown / source code / deposition / expert] to confirm." The state is one of eight values: `mapped`, `mapped-doe`, `partial`, `not-found`, `needs-evidence`, `construction-dependent`, `anticipation` or `obviousness-combination`.

**Step 4: chart the dependent claims.** Under the heading "execute, don't gesture", each asserted dependent claim gets real rows for its additional limitations, with the parent dependency noted. According to the skill, infringement or invalidity of a dependent claim requires that of its parent. Each row has seven columns: number, verbatim element, accused feature or prior-art disclosure, pin-cited evidence, mapping, state and verified. A note saying that rows should be produced does not satisfy the step.

One exception applies. When the user provides only the independent claim and asks to chart the independents for now, the dependents are omitted. The output must still name the asserted dependents left uncharted and suggest rerunning with `--include-dependents` or pasting the dependent claim text.